**Q: Is this a bug? I left `assistantResponses` out of our Cowork content capture, yet model replies are sitting in our logs next to the prompts.**

That is the default behavior on Claude Desktop version 1.17377 or later. On those versions, Cowork OpenTelemetry events that carry user prompt text also carry model response text by default, even when content capture doesn't include `assistantResponses`.

Content capture is the set of categories that choose which content events carry: `userPrompts` covers user prompt text and `assistantResponses` covers model response text. Leaving out `assistantResponses` is therefore not enough on its own to keep replies out while events carry prompts. When you plan an export on a Team or Enterprise plan, expect prompt text and response text to arrive together on these versions.